Signing and accepting are controlled in separate places for ID tokens in the Sign in with Claude beta. What gets accepted depends on the algorithm setting in the developer's library or service, for example a WorkOS connection, and that setting does nothing more. How Anthropic signs the tokens depends solely on one switch in the Claude Console, the app's **ID token signing algorithm** setting.